A running-total variable in the test script for a Claude-based weather-alert rewriter goes up only when a case succeeds. After a night with many timeouts, the developer suspects the total is lower than what was billed.

Claude's eval hill-climbing loop never tracks spend as a maintained counter. When an improvement run is measured against a budget, cumulative spend is recomputed from the recorded files as the sum of two parts. The first is `sum(cost_usd)` over every `vN/results.jsonl`, the per-case results of each round. The second is the billed `usage` recorded on failed attempts in each variant's `errors.jsonl` sidecar, the file that holds retries, timeouts and served-model mismatches. Failed spend is still spend, so leaving out the second part understates the total. The developer should delete the variable and add up both sets of files whenever the budget is checked.